**Q: I run a small nonprofit and just started with Claude. Should I explain where our files and records are every time I ask for something?**

The pattern that Claude Academy teaches in its tutorial "Claude for nonprofits in action: getting started" is to explain it a single time. The tutorial sums this up as "Tell Claude where things live, once." You have Claude learn where your organization keeps everything, and Claude saves that map to memory so later tasks can draw on it. In the tutorial's example, an operations lead does the setup up front. When a grant report comes due weeks afterward, Claude already knows which tools to use and drafts the report.